**Q: A colleague told me every Fable model and all the recent Opus versions get 1M tokens in chat. We're on a Team plan and I usually use Opus 4.8. Is she right?**

Not for chat. On paid plans (Pro, Max, Ultra, Team, Enterprise), Claude Opus 4.8 has a 500K token context window when you chat with Claude. Four other models share that 500K size in chat: Claude Fable 5, Claude Opus 4.7, Claude Opus 4.6 and Claude Sonnet 4.6.

Her figure does fit other places. Claude Fable 5, Claude Opus 4.8 and Claude Opus 4.7 each have 1M tokens in Claude Code and in Claude Cowork. If you want 1M tokens in chat from those model families, choose Claude Opus 5.5, Claude Opus 5, Claude Fable 5.2 or Claude Fable 5.1.